Three AWS accounts carry client traffic for a subtitle-generation service that calls Claude through Amazon Bedrock. Its admin remembers agreeing to no-retention terms a while ago and can't tell whether that settled the matter for all three accounts, or for any.

On Amazon Bedrock, zero data retention (ZDR) for end customers is set up for each AWS account that serves them, so the service has three accounts to work through. The terms are a separate question. If the version that the admin accepted is the one that Anthropic's Verification Portal shows, there is no need to accept again. The accounts may also differ in state, because AWS might already have turned on ZDR for some of them. To learn which ones have it, the admin asks the company's Anthropic account team.